**We hardcoded an `elst_` ID when we launched EFS on Bedrock. Fine to reuse it for every new signup?**

No, fetch the newest one. That ID names a version of Anthropic's eligibility list, which shows who qualifies for Enterprise Frontier Safeguards (EFS). A platform on Amazon Bedrock should use the newest list for new end customers. This Python call gets the newest list's ID:

```python
client = anthropic.Anthropic()

page = client.beta.user_profiles.eligibility_lists.list(
    policy="efs_edc_20261119",
    limit=1,
)

for version in page.data:
    print(version.id, version.file.size_bytes, version.file.sha256)
```

The other recurring job is tracking each end customer's approval status after onboarding, since an end customer who loses approval needs EFS turned off for their project.